**Release checklist: before shipping live previews on Claude Managed Agents**

Live previews add `event_start` and `event_delta` events to a Claude Managed Agents (beta) stream so that assistant text can be shown as it is generated. Check each item before release.

- [ ] **Shell examples survive copy and paste.** Every stream URL in scripts and runbooks is either quoted or spells the parameter `event_deltas%5B%5D`. Left bare, the `[]` in `event_deltas[]` acts as a glob pattern.
- [ ] **Each panel reads the right stream.** The primary agent's text comes from `GET /v1/sessions/{id}/events/stream`. A subagent's in-progress text comes only from `GET /v1/sessions/{sid}/threads/{tid}/stream`, opened with its own `event_deltas[]`. The session stream does not relay previews from child threads.
- [ ] **The event router handles names without a dot.** Code that splits a type into `{domain}.{action}` needs a special case, because `event_start` and `event_delta` are the only types outside that convention.
- [ ] **Nothing requires `id` or `processed_at` on preview events.** They have neither field at the top level. The only identifier they carry is that of the event being previewed.
- [ ] **No feature polls for previews.** `GET /v1/sessions/{id}/events` never includes them, so a view built on polling displays buffered messages only.
- [ ] **Interface states follow the real sequence.** On a normal turn, `session.status_running` comes first and `span.model_request_start` second. Then `event_start` arrives, followed by the `event_delta` events and the buffered `agent.message`. `span.model_request_end` closes the sequence, so the final message is already in hand when the span ends. An errored or interrupted turn can skip the buffered message, and that path needs its own check.